To show users which form field caused a failure, a developer at a veterinary clinic software company picks names out of error sentences with regular expressions. The Claude Tag API (beta, Claude Enterprise organizations only) makes that unnecessary, because errors on Bundle changes carry the offending values in `error.details`:

| `error.details.error_code` | Field in `error.details` |
|---|---|
| `repository_read_only`, `repository_writable` | `repositories` |
| `plugin_not_available` | `plugin_ids` |
| `credential_already_exists`, `credential_host_in_use` | `credential_id` |
| `repository_renamed` | `current_names` |

`credential_id` identifies the conflicting credential in the Bundle. `current_names` differs from the others: the added entry was a renamed repository's former name, and this field gives the name to use. The form can swap that name in and send the list again.